A team lead named Hana wrote a guard that stops Claude Code from running tools unless the session is based in one particular repository. A colleague on an older install noticed that the guard let everything through.

The guard is a `PreToolUse` hook, a command that runs before tool calls and blocks one by exiting with code 2. It reads `session_root_dir`, the absolute path of the directory the session works from. That field needs Claude Code v2.1.359 or later, and her script skipped the comparison when it was missing. A hook that blocks based on this field should also block when it's absent:

```python
import json, sys

root = json.load(sys.stdin).get("session_root_dir")
if root != "/home/user/my-project":
    print("Unexpected or unknown session root", file=sys.stderr)
    sys.exit(2)
```

Hana also shouldn't read the value as consent. Claude can move the session itself, so the field doesn't show that the user approved the directory.